Legal and financial text each have a specialized Voyage AI embedding model in the previous generation. For retrieval and retrieval-augmented generation (RAG) over legal material, the model is `voyage-law-2`, whose context stops at 16,000 tokens. Finance retrieval and RAG are served by `voyage-finance-2`, which allows twice that at 32,000 tokens. The vector size is fixed at 1024 dimensions for either one.